Claude Sonnet 5.5 launched on September 28, 2026, with a warning that code written for Claude Sonnet 5 could break in five ways:

1. Turning off up-front thinking required `thinking: {"type": "between_tools"}` instead of `"disabled"`, at `high` effort or below.
2. Forced tool use (`tool_choice` types `any` and `tool`) returned a 400 error.
3. Thinking blocks were tied to the model and the conversation.
4. `computer_20251124` wasn't accepted on the Claude API and Claude Models on Google Cloud (Google managed).
5. The advisor tool rejected Claude Opus 4.8, Claude Opus 4.7, and Claude Sonnet 5 as advisors.